**Checkpoint signatures: what scheme, and over what input?**

The answer depends on the `algorithm` field of the signing key, as listed by `GET /v1/compliance/transparency_log/keys` in the Compliance API's Access Transparency transparency log (beta). Both forms are defined in terms of the note body, which is every byte of the checkpoint before the blank line, trailing newline included.

- `ecdsa_p256_sha256`: an ECDSA P-256 signature, encoded as ASN.1 DER, over the SHA-256 of the note body.
- `ml_dsa_65`: an ML-DSA-65 signature as specified in FIPS 204, over the note body, using an empty context string.

A checkpoint has one signature line per signing key. Look up each line's key through the 4-byte `key_hash` at the start of its decoded value, then apply the scheme that the key's `algorithm` names.